**Troubleshooting: input tokens jump after a round of tool calls**

*Applies to agents that use traditional tool calling on the Claude API, illustrated with the Python baseline agent on `claude-sonnet-4-6` in the Claude Cookbook's Programmatic Tool Calling (PTC) tutorial, published November 24, 2025.*

**Symptom.** One request is small and the next is many times larger. In the tutorial's baseline run, the response that issued eight `get_expenses` calls totaled 2,970 tokens, made up of 2,473 input and 497 output. The request after it took 51,744 input tokens.

**Check 1: compare usage per response.** Read `response.usage.input_tokens` and `response.usage.output_tokens` on each turn, and note which turn the growth follows.

**Check 2: see who made the calls.** The tutorial's visualization helper shows a caller for every tool call. In the baseline run each one read "Caller: model (direct)", meaning that the model itself issued it through traditional tool calling.

**Check 3: measure each result.** Every `tool_use` block, the part of a response that requests a tool, carries a unique ID that begins with `toolu_`, even when one tool is called repeatedly. The application answers with a `tool_result` block whose `tool_use_id` equals that ID, so the IDs link each payload to its call:

```python
tool_result = {
    "type": "tool_result",
    "tool_use_id": "toolu_01Wu8LLTT2sKTTqpVwGT65Lj",
    "content": str(result),
}
```

**Cause.** Here `result` is the tool's raw return value, passed along unfiltered. The mock expense tool can return several hundred detailed records per employee, and eight such results went to the model.

**Remedy.** PTC lets Claude write code that calls tools in the code execution environment and removes irrelevant data before it reaches the model's context window. It helps with third-party APIs and tools that you may not be able to modify directly.